`ncr-writeup`, a skill in Anthropic's Claude for Manufacturing plugin, writes an NCR (nonconformance report) against the specific requirement that was violated, citing a document and page. It works out how many parts are suspect, shows that reasoning, and places each part across all five locations, refusing to let unchecked locations read as clear. At the time of writing it searches earlier NCRs to report whether the problem has occurred before and whether the last fix held. If any affected parts are already at a customer, it drafts the notification against its contractual clock without being asked.